Data can fall outside a Business Associate Agreement with Anthropic even in a Claude Enterprise organization that has applied the unified HIPAA configuration and turned on Claude Code cloud sessions. The BAA doesn't extend to data that exits a cloud session through two outbound routes, so the organization should check its own network policy before it enables either one. Those routes are GitHub access, managed at **Organization settings > Connectors**, and network access, whose **Allow network egress** setting is at **Organization settings > Capabilities**.